**Can I start by deleting the Argo CD Application for our Claude Enterprise MCP tunnel stack?**

Deleting the Application is the last part of stopping the stack. Begin by turning off automated sync. Next, run the scale and wait commands from the Helm procedure, dropping `helm uninstall` along with the `&&` in front of it:

```bash
kubectl -n mcp-tunnel scale deployment/mcp-tunnel --replicas=0
kubectl -n mcp-tunnel wait --for=delete pod --timeout=330s \
  -l app.kubernetes.io/instance=mcp-tunnel,app.kubernetes.io/component=gateway
```

When the pods have gone, delete this install's Application. Swap in your own install name if it isn't `mcp-tunnel`. For the rest of the removal, an Argo CD install uses the Helm instructions anywhere that no Argo CD-specific instruction exists.